**Worked example: splitting a cost code into project and non-project spend**

A finance analyst at a Claude Enterprise organization uses the Usage and Cost Analytics API with chat and session tags, a beta report for eligible organizations that counts tagged chats and sessions outside claude.ai projects together with project usage.

**The data.** One project has the tag `cost_code` set to `CC-4410` and cost $200 USD. A chat outside the project has that same tag and cost $50 USD.

**Step 1: the total.** Grouping by `tags.claude_apps[cost_code]` yields $250 USD for `CC-4410`. Usage within the project goes to the project's value, and usage outside it goes to the chat's own value, and here the two match. A report by project tag would give $200 USD and show the remainder without a value.

**Step 2: the project share.** The analyst keeps the tag grouping and adds a second dimension, `claude_project_id`. In the Python SDK the argument becomes:

```python
group_by=["tags.claude_apps[cost_code]", "claude_project_id"]
```

For each tag value, the rows that carry a project ID are summed. For `CC-4410` that sum is $200 USD, which leaves $50 USD from outside projects. Limits apply to grouping by `tags.claude_apps`, so the analyst checks them before adding the dimension.

**Step 3: a later change.** A member then edits the chat's tag to another cost code. The $50 USD already spent stays with `CC-4410`, since earlier usage keeps its value after a tag change. Moving a chat or session into or out of a project also leaves earlier usage with its value, apart from some older usage.